**`data` in the List Agent Versions (Amazon Bedrock) response**

`data` is the response field in which List Agent Versions returns its results. List Agent Versions is the beta Managed Agents endpoint `GET /anthropic/v1/agents/{agent_id}/versions` of the Claude API on Amazon Bedrock. The field is an array of `BetaManagedAgentsBedrockAgentListItem` objects, and these objects are the versions of the agent named by `agent_id`. Alongside it, the response can carry `next_page`, the cursor for further results.